A thinking-off request on the Claude Messages API produces no preliminary reasoning. Claude moves straight to its answer, or to its first tool call, and the response contains no reasoning blocks. (On Claude Sonnet 5.5 with `"between_tools"`, progress updates still arrive as thinking blocks.) Effort does not become irrelevant in this mode: the effort setting continues to apply to the text that Claude writes and to the tool calls that it makes.